**Q: Before I rebuild everything: two files and an agent that I made on Claude Platform last week don't appear anymore. What should I check first?**

Look at which workspace your credential is scoped to. With Anthropic's `ant` CLI:

```sh
ant auth status
```

The output shows the active workspace. A token from `ant auth login` is bound to one organization and at most one workspace, and the Claude API returns only that workspace's resources. The usual reason that an agent, session or file seems to vanish is that your current token belongs to a different workspace from the one that created it.

If the workspace shown is the wrong one, switch to the saved login (profile) for the right workspace with `ant profile activate <name>`, or create that profile with `ant auth login --profile <name>`.